The `stakeholder-summary` skill, part of the commercial-legal plugin in Anthropic's claude-for-legal repository, includes a step called escalation-fan-out reconciliation. The skill describes the upstream contract review as a one-to-many producer: a single review can name five escalation targets across different findings, such as the Deputy GC, CISO, Privacy Officer, CFO and business owner. The plugin's `escalation-flagger` skill, however, routes one finding at a time. Reconciliation checks the named approvers against the escalations actually routed. Without it, the skill warns, the Deputy GC sees the memo and the other four approvers never do.